Students using an online history tutor type a question and then stare at a spinner until the entire explanation lands at once. The developer, who calls the Claude Messages API, has considered faking a typing animation after the full reply arrives, but that would not make the first words appear any sooner.

Streaming fits this case. It lets the model start sending its response before the full output is complete. Messages API responses can be streamed incrementally using server-sent events, so the reply reaches the application in pieces.

With streaming enabled, the tutor can process output as it arrives and update the screen while the explanation is still being written. This can significantly improve perceived responsiveness. The metric to watch is time to first token (TTFT), the time from sending the prompt until the model generates the first token. Implementation is covered at https://platform.claude.com/docs/en/build-with-claude/streaming.